**Who wants financial health and risk indicators?**

Financial health and risk indicators are the data story that matters to a nonprofit's board members. If a draft set of charts made with Claude leaves these measures in the background and the material is headed to a board meeting, the emphasis should change before the charts are finalized. A request such as "This is for our board, so lead with financial health and risk indicators" points Claude toward the metrics that this audience looks for in program data visualizations.